**First-party prices and their limits in eval costing**

First-party Claude prices are the correct per-token rates for costing an eval pass only when the app is served first-party. They are no substitute for the rates of Bedrock, Vertex or another provider. For an app on one of those, ask the user for the prices or look them up before multiplying by the summed token counts. Cached reads need their own rate in the calculation, because they cost less than base input tokens.